Session events in Claude Managed Agents (beta) come in many variants, and the `id` field cuts across them. Java code that wants the id without first working out the variant goes to the event's raw JSON. It unwraps the value, views it as an object, looks up the key `"id"`, and converts the entry to a string. Three imports support this: `com.anthropic.core.JsonValue`, `java.util.Map` and `java.util.Optional`. The starting point of the chain is the `_json()` method.

```java
for (var past : client.beta().sessions().events().list(session.id()).autoPager()) {
    Optional<Map<String, JsonValue>> obj = past._json().orElseThrow().asObject();
    System.out.println(obj.orElseThrow().get("id").asStringOrThrow());
}
```